**I've seen a "tier-3 auditor" mentioned in the eval health checklist for Claude Platform work. Is there a lighter version I can run now and then?**

There is. The checklist audits large case sets in three tiers: tier 1 is programmatic checks over the full set, tier 2 is a close read of a stratified sample, and the tier-3 auditor is the scaled-up version of a simple model review. To do that review at small scale, have a strong model read your eval's cases, the rubric and a few graded transcripts. Then ask it one question: where would a reasonable person disagree with the label? Repeat this periodically, whether or not an audit has turned up problems.